# How to ask for several values in an MCP elicitation

This procedure follows SEP-1330, the Final Model Context Protocol (MCP) proposal created on 2025-08-11. Because the proposal is a historical record, check the current MCP specification for authoritative requirements. The goal is an elicitation field, meaning a question that the client shows to the user, that accepts one to three colors.

**1. Declare an array.** When the values read well as they are, use the shape named `UntitledMultiSelectEnumSchema`. Set `type` to `"array"` and add the required `items` object, which has the form `{ type: "string"; enum: string[] }` and carries plain values without display titles. The fields `title`, `description`, `minItems` and `maxItems` are optional.

**2. Bound the selection.** Give `minItems` the smallest number of items the user may choose and `maxItems` the largest. Both are numbers, and either can be left out.

**3. Write the default as an array.** A preselected value goes inside brackets even when there is only one.

```json
{
  "type": "array",
  "title": "Color Selection",
  "description": "Choose your favorite colors",
  "minItems": 1,
  "maxItems": 3,
  "items": {
    "type": "string",
    "enum": ["Red", "Green", "Blue"]
  },
  "default": ["Green"]
}
```

**4. Read the answer as a string array.** Before SEP-1330 the elicitation result could return only primitive types. The proposal added `string[]` so that a multiple selection can reach the server:

```typescript
export interface ElicitResult extends Result {
  action: "accept" | "decline" | "cancel";
  content?: { [key: string]: string | number | boolean | string[] }; // string[] is new
}
```

Server code should allow for all three `action` values and for the fact that `content` is optional.